`reference/known-systems.md` is the registry file of the `custom-connector` skill in the Claude for Manufacturing plugin, and it is the first place the `onboarding` skill's Connector options step looks. The step refers to it by this relative path:

```
../../custom-connector/reference/known-systems.md
```

If the system's row sits under the heading "Vendor-published MCP — add via custom-connector", Claude is told to say that a vendor-published MCP exists, give its address as the row states it, and name `custom-connector` as the route. The instruction about the row's notes is: "Quote the row's notes; add nothing."